`metadata` on a Claude Managed Agents session is an optional object of key-value pairs chosen by the developer, with at most 8 keys on the session. Its companion `title` is an optional string, a human-readable name that shows up in logs and dashboards. Both can be supplied at session creation, as in this TypeScript call:

```ts
await client.beta.sessions.create({
  agent: agent.id,
  environment_id: environmentId,
  title: "Auth module review",
  metadata: { team: "backend" },
});
```